Calling a fetch method twice on one client mixes the results when that client accumulates them in instance variables. Claude pointed this out while reviewing async Python code in the memory tool demo of the May 22, 2025 Claude Cookbook "Memory & context management with Claude Sonnet 4.6". Its rewrite returns results to the caller and stores none on the object:

```python
results = await asyncio.gather(*tasks)
return results
```

With the shared mutable state gone, repeated calls are safe and one instance can be reused. Those lines end `fetch_all()` in the fixed `AsyncAPIClient`.